A Windows 10 user who finds that the Code tab's terminal and `!` commands don't work in Claude Desktop may be seeing the result of an earlier blue screen. On computers that showed a blue screen as Claude opened, the app switches to a different way of starting afterward, lowering the chance of another one, and those two features are unavailable in that state. This behavior came with v19.56994.1 on 2026-12-22.